The `enabled` status that Amazon Bedrock displays for Enterprise Frontier Safeguards (EFS) is not proof that EFS is running. Bedrock can show that value before the organization has connected any storage of its own. EFS, which is in beta on Bedrock, becomes live only after the organization connects its own Amazon S3 bucket. A status of `enabled` with no connected bucket therefore describes an unfinished setup, in which AWS-managed storage still holds copies of prompts and responses.